Marco's platform team connected several internal tools to Claude Code, including a ticket tracker and a database helper. He wants a record of which of these tools Claude Code called and with what arguments, and so far he has been asking developers to paste their terminal history.

These tools are MCP servers, and Claude Code's OpenTelemetry export can audit them with call detail. Marco enables telemetry and the logs exporter, then sets `OTEL_LOG_TOOL_DETAILS=1`:

```bash
export CLAUDE_CODE_ENABLE_TELEMETRY=1
export OTEL_LOGS_EXPORTER=otlp
export OTEL_LOG_TOOL_DETAILS=1
```

MCP operations then produce structured events containing details such as the server name, the tool name, and the call arguments. These sit alongside the standard identity attributes, so each call can be tied to the user and session that made it.